Seven days of an active Team plan is what a Team Owner or Primary Owner waits before claiming the team's credits. This matters to anyone who received monthly API credits on Claude Max or Ultra and then moved a personal account into a Team organization, since that move cuts the plan's link to the Console organization and ends new credits. Moving to Enterprise also ends new credits. Existing ones can be spent until their expiry, and Enterprise plans have no eligibility for monthly API credits.